**Reading an always-on worker piece by piece (Python SDK, Claude Managed Agents beta)**

A worker is the process on your host that claims sessions of self-hosted Claude Managed Agents from a queue. This always-on worker polls continuously:

```python
import asyncio
import contextlib
import os
import signal
from anthropic import AsyncAnthropic
from anthropic.lib.environments import EnvironmentWorker


async def main() -> None:
    environment_key = os.environ["ANTHROPIC_ENVIRONMENT_KEY"]
    environment_id = os.environ["ANTHROPIC_ENVIRONMENT_ID"]
    async with AsyncAnthropic(auth_token=environment_key) as client:
        worker = EnvironmentWorker(
            client,
            environment_id=environment_id,
            environment_key=environment_key,
            workdir="/workspace",
        )
        task = asyncio.create_task(worker.run())
        loop = asyncio.get_running_loop()
        for signum in (signal.SIGINT, signal.SIGTERM):
            loop.add_signal_handler(signum, task.cancel)
        with contextlib.suppress(asyncio.CancelledError):
            await task


asyncio.run(main())
```

*Imports.* `AsyncAnthropic` lives in `anthropic`, while `EnvironmentWorker` comes from `anthropic.lib.environments`.

*Credentials.* The environment key authenticates the worker. It is read once from `ANTHROPIC_ENVIRONMENT_KEY` and used in two places: the client takes it as `auth_token`, and the worker takes it as `environment_key`. `ANTHROPIC_ENVIRONMENT_ID` supplies the environment's ID.

*Directory.* `workdir` names the working directory, which has to be present before startup. A new host needs `/workspace` created and made writable for the user that runs the worker.

*Polling.* `worker.run()` begins the polling, inside the client's `async with` block.

*Signals.* Because `worker.run()` is wrapped in a task, `SIGINT` and `SIGTERM` can be routed to `task.cancel`. Cancellation, unlike killing the process, gives the worker the chance to stop the work item it is handling and to upload memory files that changed. `contextlib.suppress` absorbs the resulting `asyncio.CancelledError` during `await task`.